**Troubleshooting: Update Plugin Marketplace requests that fail**

This entry covers `POST /v1/organizations/plugin_marketplaces/{marketplace_id}`, the Claude API Plugins API method that sets the default installation setting of an organization's plugin marketplace.

**The response is HTTP 403.** A 403 can have more than one cause, so inspect the body. If `error.details.error_code` is `sandbox_egress_restricted`, you have received the method's listed error code, which comes with status 403. Also check which marketplace you targeted. A member's personal marketplace cannot be updated through this method, and trying to do so returns 403. Only the organization's own marketplaces can be changed here. Like any method of the API, this one can also return the general HTTP errors.

**You are unsure the key is right.** The accepted credential is an Admin API key with the `write:plugins` scope. Confirm both the key type and the scope.

**Requests fail during a busy period.** The limit is 60 requests per minute per organization. That allowance does not belong to this method alone: every Plugins API request that creates, changes, or deletes something draws on it. Another job in the same organization that modifies Plugins API resources uses up the same 60.

**Nothing in the Plugins API works for your organization.** Check the organization type. Claude Enterprise organizations are the only ones served. A Claude Platform (Claude Console) organization has no access, and an organization with HIPAA readiness enabled has none either.